Claude for Android subscriptions to the Pro, Max, or Ultra plan are handled and paid for directly on the Android device. To cancel, open the side menu in the app and tap the gear (or your initials or photo) at the bottom. Tap "Billing," then "Manage subscriptions," and follow the prompts in Google Play. A cancellation made at least 24 hours before the next billing date avoids the next charge.